# Interactive connectors in the Claude apps

A connector links Claude to an outside service. An interactive connector also brings an app from that service into the conversation. When someone asks for something the connector can show, Claude displays the app right in the chat, and the person can click, filter, or edit in it without leaving. Task trackers and analytics tools are typical examples. A question about a project can bring up the project board from a task tracker, where tasks get checked off as the work proceeds, and asking Claude for a different project brings that one up.

The app is more than a picture of the service. Some of what a person selects in it takes effect in the service immediately, so it is worth learning what asks for approval before starting.

Interactive connectors are available in four places: claude.ai on the web, the Claude desktop app, Claude for iOS, and Claude for Android. Because each developer builds their own app, there is no single standard interface. What appears on screen, and which actions are possible, differ from one connector to the next.

On claude.ai and in the desktop app, the Connectors directory has a list that contains only interactive connectors. It is labeled **In-chat UI** and opens at https://claude.ai/directory/in-chat-ui. Someone who finds a suitable connector there adds it from the directory, in claude.ai or the desktop app. The app is part of the connector, which means nothing else has to be turned on to get it.